# How to Write Down a Brand Voice with the brand-review Frameworks

Besides reviewing copy, the brand-review skill (`/brand-review`) in Anthropic's Marketing plugin helps a team document its voice. These steps use its frameworks.

**1. Place the brand on seven spectrums.** Formality runs from formal and institutional to casual and conversational. Authority runs from expert and authoritative to peer-level and collaborative. Emotion spans warm and empathetic to direct and matter-of-fact, and Complexity spans technical and precise to simple and accessible. Energy sets bold and energetic against calm and measured. Humor sets playful and witty against serious and earnest. Innovation contrasts cutting-edge and forward-looking with established and proven.

**2. Fill in the template for each chosen attribute.**

```
**[Attribute name]**
- **We are**: [what this means in practice]
- **We are not**: [common misinterpretation to avoid]
- **This sounds like**: [example sentence demonstrating the attribute]
- **This does NOT sound like**: [example sentence violating the attribute]
```

**3. Note how tone adjusts the attributes.** The attributes are fixed, and tone raises or lowers them by context. A "bold and warm" brand leans on boldness in a product launch and on warmth in an incident response. Both qualities remain present each time, with a different balance.

**4. Settle the mechanics and enforce them consistently.** Decide whether to use the Oxford comma and contractions, and whether headings take sentence case or title case. Choose spaced or unspaced em dashes, "%" or "percent", a date format, and 12-hour or 24-hour time. For numbers, either spell out 1-9 with numerals from 10 up, or use numerals always. Finally, decide whether list fragments end with periods.